Shoppers spend twenty turns designing a sofa with a furniture configurator built on Claude Opus 5.6. Then the stock system reports that green velvet is discontinued. The rule has to hold even when a shopper insists on that fabric, and the developer sees three places to put it in a Messages API request.

A `user` message is cheap, but it is treated as the end user speaking, not the operator who runs the app. The top-level `system` field has operator priority, yet editing it misses the prompt cache for the system prompt and all cached messages after it. A mid-conversation system message avoids both drawbacks: it outranks conflicting user requests and leaves the cached prefix untouched.

Append it to `messages` where the fact becomes known:

```json
{"role": "system", "content": "Green velvet is discontinued. Do not add it to any design."}
```

Instructions for the entire conversation can stay in the top-level `system` field.